**Q: Long chats with Claude fill up sooner than my visible text explains. Could old reasoning be taking the room, and is that the same on every model?**

It could, and the behavior isn't uniform. Thinking, the reasoning that Claude does before it answers, counts against the context window. In the Messages API, earlier thinking blocks stay in the conversation and count as input. The response leaves out thinking text by default, so a count of visible text can miss this.

Which earlier thinking blocks are kept depends on the Claude model. A context budget worked out for one model may therefore not carry over to another, and you should check the rule for the model you call. To free the space that earlier blocks occupy, use thinking block clearing.